Before removing the shared credential from its containers, an architecture firm audits the images behind its floor-plan review agent. Some use a command-line worker, others Python, TypeScript or Go, and all were pinned to package versions a while ago.

In Claude Managed Agents self-hosted sandboxes (beta, header `managed-agents-2026-04-01`), a worker can run without the environment key, which opens every session in the environment, by authenticating with the work item's secret, which Anthropic issues for a single session. Running on that secret alone requires one of these versions or later inside the sandbox:

| Worker | Minimum version |
| --- | --- |
| `ant` CLI | 1.32.0, or 1.33.0 to use memory stores |
| Python SDK | 1.5.0 |
| TypeScript SDK | 0.125.0 |
| Go SDK | 1.72.0 |

Any image below its threshold needs rebuilding, because an older worker exits with an error and runs no tool calls.